A business can ask Claude about the calls, direction requests, clicks and location views on its Google Business Profile, along with search keywords, reviews, ratings, local posts and photos. Confirmed changes, for example publishing or updating, fall in the same scope. The Windsor.ai for Web Analytics plugin in the Claude marketplace groups all of this under its `google-business-profile` skill.